**Mid-job requests that work in a terminal and not elsewhere**

Ben's site-publishing tool pauses during long runs to request information from Claude Code. It behaves well in his terminal, but a colleague who starts it from a claude.ai chat sees the job cancelled.

The tool is a Model Context Protocol (MCP) server whose tasks report `input_required` and list their requests in `inputRequests`. Whether a request is served depends on its method and on where Claude Code runs. `elicitation/create`, which asks a question, reaches a person in interactive terminal sessions. `roots/list` is served outside the cloud, and a server shouldn't depend on it in cloud sessions and claude.ai chats.

When Claude Code can't serve a request, it asks the server to cancel the task. If Claude reports in a cloud session or chat that a task was cancelled because it asked a question, the colleague should start it again from an interactive terminal session.